**Loading the first engagement data in a Zoom Contact Center web app**

For its first render, a Zoom Contact Center web app that keeps per-engagement state needs the current engagement's ID and status. The example in Claude's partner-built Zoom plugin (anthropics/knowledge-work-plugins) gets both at once by passing two `zoomSdk.callZoomApi` calls to `Promise.all`. It stores the ID, makes sure a state entry exists through `ensureState` when the ID is not empty, and renders with the status. These steps form the async function `hydrate()`, which is invoked at startup.

```javascript
async function hydrate() {
  const [ctx, status] = await Promise.all([
    zoomSdk.callZoomApi("getEngagementContext"),
    zoomSdk.callZoomApi("getEngagementStatus"),
  ]);
  currentEngagementId = ctx?.engagementContext?.engagementId || "";
  if (currentEngagementId) ensureState(currentEngagementId);
  render(currentEngagementId, status?.engagementStatus?.state);
}
```